**Q: When's that Anthropic webinar about hooking Claude up to email and calendar? And is it just Anthropic running it?**

The webinar is titled "Connectors: put Claude to work in the tools you use every day," and it was scheduled for December 18, 2026, from 10:00 to 11:00 AM PT. Anthropic is not hosting it alone: its partner Andela joins for the 60-minute live session, with live Q&A to follow. The topic is connecting Claude to the email, calendar, files and chat that people already use. Two featured speakers were listed, Cory Hymel, Head of Research at Andela, and Ethan Abrams from Customer Success at Anthropic.